Marek, a backend developer, is forty minutes into a migration with Claude Code in his terminal when his daughter's school calls. The migration runs against a database that exists only on his desktop, and Claude may need an answer from him soon.

Remote Control fits his case twice over: the work is already under way on his machine, and it needs something only that machine has. With Remote Control, Claude keeps running locally while a phone or browser acts as a window into the session. Marek types this in the running session:

```
/remote-control
```

His desktop must stay on, and the `claude` process must keep running. Remote Control works on Pro, Max, Ultra, Team, and Enterprise plans, but not with API keys. On Team and Enterprise, an Owner first has to enable the Remote Control toggle in Claude Code admin settings.